**Q: Will `/v1/messages/count_tokens` reject a payload that still has `billing_policy` in it?**

Not when the request carries the `user-profiles-billing-2026-10-01` beta header. `billing_policy` is the request field used by Linked billing, the beta Claude Platform OAuth feature that lets a customer's own Claude organization pay for Claude usage in your product. With that header on the request, the Claude API's token counting endpoint accepts the field and ignores it, so you don't need to remove it before counting tokens.

The header is the condition to watch. If your token counting calls go through different code from your Messages API calls, confirm that they also send `user-profiles-billing-2026-10-01` whenever `billing_policy` stays in the body.